**Timeline: from the Programs page to the first Safety Case**

Enterprise Frontier Safeguards (EFS, in beta) gives eligible organizations Zero Data Retention on Claude's most capable models. On Claude Platform, adoption passes through four stages.

**Stage 1: terms.** After Anthropic confirms eligibility, an Organization Admin accepts the terms from the Programs page in the Claude Console. These are the EFS and Enterprise Data Controls terms, and the single acceptance grants both. Enterprise Data Controls is a set of options for Anthropic-managed storage. Acceptance gives EFS access only to organizations that don't process protected health information (PHI), and a Business Associate Agreement doesn't change that.

**Stage 2: storage.** The organization sets up customer-owned storage, a bucket in its own cloud account. This is where Sealed Safety Data lands: prompts, responses and model reasoning, encrypted in Anthropic's format. The bucket is mandatory for EFS, and owning it doesn't let the team read its Sealed Safety Data. The cloud provider bills for storage, reads, writes and egress as usual.

**Stage 3: effect.** From the moment EFS takes effect for a workspace, it reaches all requests to all models there, even models with no data retention requirement. It covers Messages API requests, but not data that features such as the Files API or Batch API store for their own use.

**Stage 4: review.** Automated safety monitoring, run by Anthropic, flags cases, and Anthropic sends them to the organization as Safety Cases. Anthropic Human Review is always off under EFS, so the organization's own people take each case in, investigate it and respond.

Access works differently elsewhere: through AWS on Amazon Bedrock, and through the Anthropic account team on Claude Models on Google Cloud (Google managed).